An `[UNCERTAIN: ...]` flag is a marker that can appear in output from the legal-clinic plugin in Anthropic's claude-for-legal repository. The plugin's student onboarding skill, `/ramp`, introduces it under the habit "When uncertain, it says so." According to `/ramp`, the flag is a prompt to research the point or ask the professor, "not to delete the flag and move on."